**Q: I connected a `puppeteer` MCP server to Claude Code. How do I write a permission rule for all of its tools, and how do I write one for a single tool?**

Claude Code permission rules name MCP tools with double underscores. The pattern `mcp__<server>__*` matches every tool from one server, and the full name `mcp__<server>__<tool>` matches exactly one tool.

For your server, `mcp__puppeteer__*` uses the wildcard to cover all of its tools, and the bare `mcp__puppeteer` covers them all too. To target only the `puppeteer_navigate` tool, write `mcp__puppeteer__puppeteer_navigate`. This settings entry allows just that tool:

```json
{
  "permissions": {
    "allow": ["mcp__puppeteer__puppeteer_navigate"]
  }
}
```

One caution on the bare form: if a server's name contains `__` or ends in `_`, use the wildcard form with the whole name.